**What does /metrics-review do?**

`/metrics-review` is a skill that ships with the Product Management plugin for Claude Cowork. It reviews and analyzes product metrics, with trend analysis and actionable insights. The skill arrives already structured around three steps: find the anomaly in the data, segment until the driver of that anomaly is isolated, and write the story of what happened. That makes it a natural starting point when, say, your activation funnel shifted this week and you need a written explanation. If your admin manages plugins and this one isn't available to you yet, a plain prompt asking Claude for those same three steps also works.